A conference-agenda builder sends schema-bound requests to `claude-opus-5-5` and assumes that newer models are automatically among its backups. Some refusals still come through unanswered.

For server-side fallback on the Claude API (beta header `server-side-fallback-2026-07-01`), extra rules apply when a request has a schema and the requested model is Claude 5.5 or earlier. With `fallbacks: "default"`, models later than Claude 5.5 are skipped, so the refusal can stand. Such a model is tried only when it is listed in `fallbacks`.

Listing one brings two conditions. That attempt follows the newer model's own rules, and in rare cases it stops with `schema_enforcement_failed`, which the agenda builder should handle. The API also returns a 400 error if the request includes a strict server tool other than code execution, so the developer should review the tool list before making the change.